**Q: Version 4 of our test-writing agent is the one we validated. Can a Claude Managed Agents coordinator be held to it? And what happens if I skip the version?**

Use the agent reference form of a roster entry, `{type: "agent", id, version?}`, inside `subagents.predefined_agents` of the coordinator's `multiagent_20261001` block (beta). In Python:

```python
"predefined_agents": [
    {"type": "agent", "id": test_writer.id, "version": 4},
    {"type": "agent", "id": reviewer.id},
]
```

The first entry pins version 4, so the coordinator delegates to that version of the test writer. The second omits `version`, which is still a pin: it fixes on whichever version of the reviewer is latest at the time the coordinator is saved. Don't read the missing `version` as "follow every later release of this agent."